**Q: I use Claude Duet's "Access all my projects" switch, but there's one Claude Code project I want it to leave closed to my other projects. Its access setting already says off. Is that enough?**

Not necessarily. In Claude Code Projects (public beta), the switch also opens projects whose setting shows as off simply because you never changed it. To exclude a project, you need to turn off its **Let Claude access this project from elsewhere** setting yourself, under **Project settings > General** at claude.ai/code or in the desktop app. Since yours already shows as off, turn it on and then off again.

This has a side effect: Claude Duet then loses access to that project too. Cross-project access is available on Pro, Max, and Ultra plans.